# Checklist: Before Merging Java Code That Calls a `putAdditional` Method

Teams using the Anthropic Java SDK for the Claude API sometimes need an undocumented parameter, one that has no dedicated builder method. The `putAdditional` methods add such values. In this sample, `params` is an existing `MessageCreateParams`, and `JsonValue` is the SDK's class for raw JSON:

```java
MessageCreateParams extended = params.toBuilder()
    .putAdditionalHeader("Secret-Header", "42")
    .putAdditionalQueryParam("secret_query_param", "42")
    .putAdditionalBodyProperty("secretProperty", JsonValue.from("42"))
    .metadata(
        Metadata.builder()
            .putAdditionalProperty("secretProperty", JsonValue.from("42"))
            .build()
    )
    .build();
```

**Is the input trusted?** For security reasons, all four methods should be given trusted input data only. A value passed this way can take the place of one that the client sets, a header for instance.

**Is the name already set on the builder?** If so, the SDK can send the earlier value and the new one together.

**Is the value at the right level?** Headers, query parameters and top-level body properties go on the builder of the params class. An undocumented parameter on a nested header, query parameter or body class, such as `Metadata`, goes through `putAdditionalProperty()` on that nested builder.

**Is the right object being sent?** Request objects are immutable and have no setters. `toBuilder()`, available on most classes, yields a builder for a modified copy, and changes to it leave already built objects alone. The extras therefore live on `extended`, while `params` retains its original values.

**Were the values inspected?** On `extended`, call `_additionalHeaders()`, `_additionalQueryParams()` and `_additionalBodyProperties()` to see what was added. The nested property is read from the built `Metadata` object with `_additionalProperties()`.